Three kinds of student work always pass through the supervising attorney, whatever else a law school clinic configures: a status update to a court, a draft filing for a court or agency, and a client letter that carries substantive advice or bad news. Only the routine gates can be changed. This rule appears in the review-gate table of the `build-guide` skill, part of the legal-clinic plugin in the anthropics/claude-for-legal repository, under the label "always supervisor — cannot override".